**How to confirm that an NDA qualifies as GREEN with triage-nda**

GREEN is the standard-approval class in triage-nda, a skill for screening non-disclosure agreements (NDAs) in the legal plugin of Anthropic's knowledge-work-plugins repository. All ten conditions must be true.

1. Confirm that the NDA is mutual, or unilateral in the appropriate direction.
2. Verify that every standard carveout (exclusion from confidentiality) is present.
3. Check the term: 1-3 years, with confidentiality surviving 2-5 years.
4. Make sure there is no non-solicitation, non-compete or exclusivity provision.
5. Look for a residuals clause. There should be none, or it should be narrowly scoped.
6. Confirm a reasonable governing law jurisdiction.
7. Check that remedies are standard, with no liquidated damages.
8. Verify that permitted disclosures include employees, contractors and advisors.
9. Find a retention exception for legal/compliance needs in the return/destruction provisions.
10. Confirm that confidential information is defined with reasonable scope.

Two steps depend on definitions elsewhere in the skill. For step 5, a narrow residuals clause is one limited to information retained in the unaided memory of individuals, and it does not apply to trade secrets or patented information. For step 7, it is standard for an NDA to acknowledge that breach may cause irreparable harm and that equitable, or injunctive, relief may be appropriate. Pre-determined damages clauses should be avoided, and remedies in a mutual NDA should apply to both parties equally.

An NDA that meets all ten conditions proceeds to signature under standard delegation of authority, and no counsel review is required. The skill nonetheless says that it does not provide legal advice and that qualified legal professionals should review its analysis before it is relied upon.